A request that runs a deployment immediately through the Claude API, using the beta Run Deployment Now endpoint, can carry two optional string headers and one optional array header. The array holds `AnthropicBeta` values and is sent as `anthropic-beta`. One of the strings goes in `anthropic-version`, while the other goes in `anthropic-workspace-id`. Each is optional on `POST /v1/deployments/{deployment_id}/run`.